`claude_chat_settings_updated` is an activity type in the Claude Compliance API's activity feed, which is read with `GET /v1/compliance/activities`. It records that a user updated the settings for a conversation. The required `claude_chat_id` string is the tagged ID of that conversation, and the optional, nullable `claude_project_id` holds the ID of the project the chat belongs to, if any. An excerpt with other fields such as `actor` left out:

```json
{
  "type": "claude_chat_settings_updated",
  "claude_chat_id": "claude_chat_01HX...",
  "claude_project_id": null
}
```